**Questions a head of research might ask about Anthropic's life sciences vision**

*What does Anthropic project for discovery work?*
The Enterprise AI Transformation Guide for Life Sciences closes with a vision called "AI-first enterprises that reshape life sciences." There Anthropic describes research teams cutting months from discovery timelines. The mechanism it gives is AI agents that synthesize decades of literature and bring novel targets to the surface.

*Over what period, and how firm is the claim?*
The horizon is six months, and the wording is conditional: "Six months from now, your organization could look different." Anthropic offers the compressed timelines as something an organization could reach.

*How does Anthropic frame the choice about adopting AI?*
It frames the choice as one of competitive position. Anthropic contends that whether AI will reshape life sciences is not the question. What remains undecided, in its view, is whether a given organization leads the change or trails competitors who moved first.

*Through which products does the guide say to reach Claude?*
It names three: Claude for Microsoft 365, Claude Cowork and Claude Code.

*Is one of them tied to a particular kind of work?*
Claude Code is. Anthropic recommends it for speeding up scientific and regulatory engineering workflows, and it is the only one of the three that the guide's closing list of next steps pairs with a stated use.